A solo founder, Henrik, answers his own customers between coding sessions. He has just had a complaint assessed by Claude and wonders what help is available beyond the assessment.

The last step of the ticket-triage skill in Anthropic's customer-support plugin, from anthropics/knowledge-work-plugins, tells Claude to offer next steps after presenting the triage. The skill words them as four questions:

- "Want me to draft a full response to the customer?"
- "Should I search for more context on this issue?"
- "Want me to check if this is a known bug in the tracker?"
- "Should I escalate this? I can package it with /customer-escalation."

These are framed as offers, so Henrik picks the follow-up that suits the case. If the complaint is vague he might ask for more context, and if it needs passing upward he can accept the offer to package an escalation with `/customer-escalation`.